The daily-production-report skill in Anthropic's Claude for Manufacturing plugin divides reschedule work into two lists. Four things are out of scope: re-optimising the day, sequencing every job across every cell, balancing load across the plant, and anything presented as optimal. Four are in scope: one or two specific moves, moving one job and tracing what that displaces, naming what still misses its date after the move, and something presented as checked with the checks listed.